**Three questions to answer before a Claude grid search begins**

How much of the token volume is output? How many turns does a typical task need? Do results move when effort changes? A developer migrating a Claude-powered app and hoping to cut cost answers these three questions first, while spending on the grid of model tiers and effort levels is still zero. The answers are the signals known as output-token share, turns per task and effort sensitivity. In the eval-driven cost-reduction procedure, the step that gathers them is the round-0 diagnostic.